Lena is prototyping a video page for a community theater's rehearsals and loads the library from a hosted script rather than installing a package. Her code can't find the object it expects, and on one actor's laptop the library never loads at all. The Zoom plugin's video-sdk/web skill covers both problems under its CDN versus NPM note for the Zoom Video SDK for Web.

First, the CDN build exports as `WebVideoSDK.default`, not `ZoomVideo`, so Lena must refer to it by that name. Second, some networks or ad blockers may block `source.zoom.us`. The skill's advice is to allowlist that host or to use a permitted fallback strategy. It refers to `examples/session-join-pattern.md`, its guide with complete JWT and session join code, for more.